**Proposal summary: three options for screening user posts**

The platform can moderate user-generated content with traditional machine learning (ML), with human reviewers, or with Claude, a large language model (LLM).

| Criterion | Traditional ML | Human review | Claude |
|---|---|---|---|
| Cost and setup | Significant engineering resources, ML expertise and infrastructure costs | Even higher costs than traditional ML | Operational in significantly less time, at much lower cost |
| Meaning | Bag-of-words models and simple pattern matching often have difficulty with tone, intent and context | Excels at semantic meaning, but review takes time | Semantic understanding with quick decisions |
| Languages | Typically separate models or extensive translation | Staff fluent in each supported language | Various languages, no separate models |

Policy revisions add another difference. An established ML system is laborious and data-intensive to change, whereas Claude absorbs new or altered rules without extensive relabeling of training data.

Anthropic names seven indicators for preferring an LLM such as Claude to a traditional ML or rules-based approach. A team should check whether it wants cost-effective, rapid implementation; wants semantic understanding along with quick decisions; needs consistent policy decisions; expects policies to evolve; needs interpretable reasoning; needs several languages without separate models; or needs multimodal support.

Two of those indicators bear on user trust. Inconsistent or biased decisions can undermine it, and Claude's reasoning lowers that risk by applying complex guidelines uniformly. Transparency builds it, and Claude can produce detailed, coherent justifications whenever a platform wants to explain a decision to users or regulators.